**What works in ACME Tickets without an API key**

Catalog browsing and the merchant portal's widgets both run with no key set in ACME Tickets, the entertainment demo of anthropics/commerce-agents. Chatting is the part of the demo that depends on a credential. For chat to work, the repo-root `.env` file or the environment has to supply the variable `ANTHROPIC_API_KEY`.